**Who edits the file, and how Claude learns the outcome**

When Claude issues a `str_replace` command with the text editor tool (`str_replace_based_edit_tool`), the file is changed by your own application, because this is a client-side tool that runs in your environment. Once the replacement is made, tell Claude how it went in the next Messages API `user` message. Copy the `id` from Claude's `tool_use` block so that the outcome is paired with its request. The block that carries this report is `tool_result`:

```json
{"type": "tool_result", "tool_use_id": "toolu_01PqRsTuVwXyZAbCdEfGh", "content": "Successfully replaced text at exactly one location."}
```